**Q: Can a hook send the opening message of a Claude Code run for me? And what happens to the prompt I pass myself?**

A `SessionStart` hook can, by returning the string field `initialUserMessage` inside `hookSpecificOutput`. Claude Code uses that string as the first user message in non-interactive mode with the `-p` flag, and in Agent SDK, VS Code extension, and cloud sessions. If you also pass a prompt, it isn't lost: your prompt follows as the next turn.

```json
{
  "hookSpecificOutput": {
    "hookEventName": "SessionStart",
    "initialUserMessage": "Summarize the uncommitted changes."
  }
}
```

When the hook belongs to a plugin, install the plugin before the session starts. Claude Code ignores this field from a plugin that finishes installing after the SessionStart hooks have run.